# Connecting an Amazon S3 bucket in the Claude Console

Enterprise Frontier Safeguards (EFS), which is in beta, offers customer-owned storage: a workspace's Sealed Safety Data is kept in a bucket in your own cloud account. These steps connect an Amazon S3 bucket through the **Connect storage** dialog in the Claude Console.

1. **Choose the provider.** Select **Amazon S3** and click **Continue**.
2. **Describe the bucket.** Enter the ID of the AWS account and the AWS region where the bucket will be created. In **New bucket name**, type the name you plan to give it. The name of a bucket you already own must not be reused.
3. **Create the AWS resources.** The **Create in AWS** step has three options: **CloudFormation**, **Terraform** and **Your own tooling**. Pick one and create the resources. If you have already run this step's file, skip ahead to the test.
4. **Test.** Click **Test setup**. Anthropic inspects the bucket, its key and the roles for Sealed Safety Data, and lists whatever needs fixing.

After the test passes, each workspace that should use the bucket has to be pointed at it. Confirm first that you are signed in to the Anthropic organization whose workspaces will use the bucket. Selecting a bucket for a workspace ties the bucket to that organization, and you should regard the tie as permanent.

On the workspace's **Data retention** page, select the **Enterprise Frontier Safeguards** card, choose the bucket under **Sealed Safety Data storage**, and save. The change takes time to apply, so make it before the workspace carries traffic whose data must land in your bucket.